**Our system prompts and tool descriptions have grown messy. Does cleaning them up count as cost work?**

*And is there tooling for it, or do I eyeball everything?*

It counts. Auditing the prompt surface, meaning your prompts, skills and tool descriptions, is one part of input-token hygiene. That lever is a free win on the Claude API: it lowers spend without lowering output quality. The claude-api skill gives you two routes. Its `prompt-audit` subcommand audits the prompt surface alone. The broader `cost-optimize` workflow runs that same audit as a sub-lever of input hygiene, alongside request shape, caching, loop structure, output, batching, effort and model. Choose `prompt-audit` for the prompts only, or `cost-optimize` for the whole cost pass.